The `quote-build` skill in Anthropic's Claude for Manufacturing plugin states setup in hours and run in minutes per piece. Where a source declares its unit, converting between minutes and hours is exact and is shown once, as in "routing 7.00 min/pc = 0.117 h/pc". Where a source's unit is undeclared, the skill does not use that source for the operation until the plant says what the unit is. The dataset's `time_unit_flag` is carried onto the internal sheet.